# Questions and Answers: Step 2.2 of the clinical-trial-protocol Skill

**What is Step 2.2?**
It is the Drug/Biologics-Specific Regulatory Research step in `01-research-protocols.md`, a reference file of the clinical-trial-protocol skill in Anthropic's anthropics/healthcare repository.

**Does it run for medical devices?**
No. The condition is that intervention_type equals "drug" or "biologics". Devices have their own research step.

**Will the user see what Claude is doing?**
The step instructs Claude to tell the user when it queries a database or reviews a document. The skill's format for a database query is:

```
🔍 Searching [DATABASE] for [terms]...
```

**Which application pathways have resources?**
Four are grouped alongside the IND (Investigational New Drug) process: NDA (New Drug Application), ANDA (Abbreviated New Drug Application, for generics), 505(b)(2), and BLA (Biologics License Application). FDA guidance on choosing between an ANDA and a 505(b)(2) application is included for pathway selection.

**What does the IND group cover?**
Its entries are 21 CFR 312, an overview of the IND process, content and format, safety reporting requirements, sponsor-investigator INDs for academic or investigator studies, and guidance on when an IND is required.

**Where is IND guidance for biologics?**
The "CBER INDs" entry appears under the BLA pathway, not in the IND group.

**Which database answers which question?**
Approved drugs, labels and reviews are in Drugs@FDA, and drug codes are in the NDC Directory. A generic's Reference Listed Drug (RLD) is found through the Orange Book. Biologics and biosimilars are searched in the Purple Book.